Every time a client starts a new campaign, a video-storyboarding tool generates a fresh identifier for that client and sends it with requests to Claude. Busy studios go through four or five identifiers a month, which the developer finds handy for per-campaign reports.

For Enterprise Frontier Safeguards (EFS), that is too much change. When you offer EFS to end customers, meaning your own customers, requests carry the ID of a user profile, and an end customer's user profile shouldn't change. If a change is necessary, don't make it more than once in any 30-day period.

Assign each studio its user profile, store the ID with the client's record, and reuse it across campaigns. Track campaigns in your own data instead. Recording the date of any profile change makes it easy to block a second one within 30 days.